An alert in a live sports commentary tool fires whenever the first streamed event names a model other than the requested `claude-opus-5`. It began firing on follow-up turns that showed no handover marker at all.

Those turns were served by sticky routing, a behavior of server-side fallback (beta `server-side-fallback-2026-07-01`, on the Claude API and Claude Models on Google Cloud (Anthropic managed)). After a fallback model answers a refused request, later matching requests that set `fallbacks` go straight to it. On a stream, that decision is made before the stream opens, so `message_start` already names the fallback model, and no `fallback` block follows.

A refusal before any output also puts the fallback model in `message_start`, but a `fallback` block comes next. The alert should accept either model in the opening event, because sticky routing is best effort and the requested model can run again.